**Programmatic access and private keys**

Programmatic access, the Workload Identity Federation mode for MCP tunnels on Claude Platform (research preview), has your tunnel stack generate the CA and the server certificate locally. Only the CA's public certificate is registered with Anthropic, and the private key never leaves your environment. Two duties remain yours even with this automation: securing the private keys, and renewing the server certificate before it expires.